**We already use another review tool, plus our human reviewers leave plenty of comments. My understanding is that PR Steward picks up all of that, and not only Claude's findings. Right?**

Correct. PR Steward, the beta agent in Anthropic's Claude Ship that works on fixes for GitHub pull requests, acts on feedback from three places: Claude Ship's own Code Review agent, other review tools, and human reviewers. It also keeps pull requests up to date as the main branch changes. How it gets going is configurable, since it can either start on its own or run only when a developer asks for it.